The application code of a wedding-speech drafting tool on Claude Fable 5.2 only ever appends messages, and its author can prove it. Claude's earlier reasoning is still reported as discarded in a test that resends a conversation untouched.

Preserved thinking compares the `system` prompt, the `tools` and the earlier messages that reach the API with the record in each `thinking` block's `signature`. Anything between the code and the API can change them: a proxy, an SDK middleware or a serializer.

The self-test of `drop_block_probe.py` exposes this. Its second request, the honest replay, sends a freshly minted block back with no edit and expects `input_transformations: []`. A drop there means that something in the probe's path is already rewriting the history. The author should stop measuring, treat that layer as the first finding of the migration, and record the responses of both the honest and the edited replay in the report.